Checking that tests followed a code change can be written as a single sentence in a Claude Code plugin's `hooks.json`: "Verify tests were run if code was modified". That sentence is the `prompt` value of a hook with `"type": "prompt"`, which hands the check to an LLM, under the matcher `"*"`. It is registered on the `Stop` event in the migrated example from "Migrating from Basic to Advanced Hooks", in the plugin-dev toolkit's hook-development skill (anthropics/claude-plugins-official).